The night before a release, a product manager named Elena notices that the new dashboard shows a blank panel when a customer has no data, the error banner says only "Something failed," and two buttons both read "Submit." Her team has no dedicated writer, so these strings usually get filled in by whoever is closest.

In Claude Cowork, the Design plugin includes `/ux-copy`, a command that writes or reviews UX copy, meaning the text inside an interface. It handles microcopy, error messages, empty states and CTAs (calls to action, such as button labels). Elena can use `/ux-copy` in both directions: to write text for the empty panel, and to review the existing error banner and button labels. She needs the Design plugin added first, and it may not be available yet if her admin manages plugins.